A product manager named Greg has a launch next quarter that would be smoother with one small addition to the Model Context Protocol (MCP). "It's tiny," he tells his engineers. "If it doesn't work out, they can take it out later."

His assumption collides with the MCP design principle "stability over velocity." Adding to a protocol as widely adopted as MCP is easy, and removing from it is nearly impossible. Each addition is therefore treated as a permanent commitment and as a cost that client implementers must support. MCP moves deliberately and optimizes for decades, not quarters. A "no" today leaves the door open, while a "yes" closes it forever. Greg's engineers should argue that the addition deserves permanent support from client implementers, since a quarterly deadline does not answer that concern.